Polling is unnecessary when all an application needs from Claude Managed Agents is word of a major change, such as a session terminating, a vault being archived or a scheduled run failing. Webhooks (beta) deliver those notifications, with event families that include sessions, vaults, vault credentials, agents, deployments, deployment runs and environments. Most real-time interaction with a long-running session happens elsewhere, on the session's SSE event stream.